**It'd be nice if new people landed in the right permission groups as soon as they join. Can the invite itself handle that?**

It can in a Claude Enterprise organization that has RBAC groups. The Claude API's Create Invite endpoint (`POST /v1/organizations/invites`, beta organization API) takes an optional `rbac_group_ids` parameter, an array of strings holding up to 100 RBAC group IDs. The groups are assigned to the user when the invite is accepted. Two conditions apply to a non-empty array: it is accepted only for a Claude Enterprise organization with RBAC groups, and the key making the request must carry the `write:rbac_groups` scope. For any other organization, don't list group IDs in the request; send `email` and `role`.